Four components must all be present before a differentiated math lesson is complete. A teacher gets a formative check, either a mid-lesson prompt or a tiered exit ticket, and a bare "monitor students" does not qualify. The lesson also carries an anchor activity for early finishers and flexible-grouping language about tier assignments. Finally, each level has misconception notes combining an error pattern, a teacher prompt and a small-group signal, drawn from the Learning Commons Knowledge Graph when it is available. Anthropic's `k12-lesson-differentiation` skill sets this requirement as rule R5 of its math reference.